**One prompt on screen, no tool cut off midway**

A terminal client for Claude Managed Agents with async tools wants three things: approval prompts that don't overlap, an exit that isn't blocked by a forgotten prompt, and custom tools that complete once started. The Python reference client gets the third by running tools in ordinary non-daemon threads, which finish before the program ends. It gets the second by starting confirmation threads with `daemon=True`. The first comes from wrapping the approval step in a shared `threading.Lock`.

```python
lock = threading.Lock()

def ask_person(call) -> str:
    with lock:
        return "allow" if approve(call) else "deny"  # approve() is your code
```